**Three ways to give Claude an image**

An image can reach the Claude Messages API as encoded bytes, as a link, or as a file reference. Bytes use source type `base64` with `data` plus a `media_type`, which must be `image/jpeg`, `image/png`, `image/gif` or `image/webp`. A link uses source type `url` with a `url` field, and a file reference uses source type `file` with `file_id`. Whichever you choose becomes the `source` of a content block whose `type` is `"image"`, as in this example with a placeholder address:

```json
{"type": "image", "source": {"type": "url", "url": "https://example.com/photo.jpg"}}
```